What `helm uninstall` does to the `cma-sandboxes` chart for Claude Managed Agents (beta) is incomplete in a risky way. It deletes the chart's network policies, but the sessions' sandboxes go on running without them. Two actions have to come first: stopping the dispatcher, the component that gives each session its pod, and deleting the sandboxes. The Removal section of the chart's install guide on GitHub gives the order to follow.